**`urlPolicy` (Python: `url_policy`): when the SDK calls it**

`urlPolicy` in TypeScript, `url_policy` in Python, hands your URL check to the beta browser toolset in Claude's SDKs. The SDK invokes it ahead of every `navigate` call to a URL, and `navigate` is its entire field of view. Requests made by a page never reach it, nor do pages opened by other routes, such as a link Claude clicks or a redirect. Those need interception in the driver, the class you supply to operate the browser (`MyBrowser` below).

```typescript
const browser = new MyBrowser(backend, { urlPolicy });
```